During a code review, a backend engineer sees that a teammate copied a Zoom document path from a sample workflow, and she wonders whether that sample is the right place to get path names. It is not, according to the Zoom plugin in Anthropic's knowledge-work-plugins repository.

The plugin's Zoom Docs reference file, `zoom-docs.md` in the rest-api skill, is meant for endpoint discovery and inventory. Its methods and paths are generated from the official Zoom API Hub `paths` object. The file gives this instruction: "Use `../examples/` for orchestration patterns, not as the canonical source of path names." She therefore checks the teammate's path, for instance `/docs/file_uploads`, against the reference file, and she keeps the examples directory for orchestration patterns only.